**Q: There's a result-so-far.md in my siege folder. That's only a snapshot in case I stop early, and proof.md is still the real output, right?**

Right. In `/math-proof:siege` (math-proof plugin for Claude Code), when the judge reports "Goal change: raised", meaning a proved goal has been lifted to a more significant statement, the skill copies the file or files holding the earlier goal's proof to `DIR/result-so-far.md` in the run directory, overwriting any earlier copy. It exists for a user who stops the run at that point. Nothing later in the run reads it, and `proof.md` remains the deliverable. On a problem that fixes its claim, no raise happens, so the file is never written.